**Verifying that an estimating model matches the drawing**

A hand calculation from the drawing's dimensions is used to check the CAD model once it is built: bodies, bounding box and volume are read back and compared with it, and both are stored in `model_checks`. Individual features are traceable too, since every row lists a dimension, the tolerance as read, a `reading_basis`, and the view and zone. Modeling proceeds prismatic first, through sketch, extrude, hole or cut, fillet and chamfer. These steps are part of geometry path C2 in the rfq-to-quote skill of the Claude for Manufacturing plugin.